Marta teaches a weekend course on building tool servers for AI assistants. Her students keep stashing workflow data in whatever per-connection storage the framework offers, and she spends an hour of every class explaining a concept that she would rather skip.

Both frustrations appear in SEP-2567 (created 2026-03-11, status Final), the Model Context Protocol (MCP) proposal that removes sessions instead of defaulting them off. First, offering session-scoped state in the spec leads server authors to use it for workflows that explicit IDs would serve better. Second, every protocol concept has to be implemented by SDK authors, documented, and learned by new users, so fewer primitives mean less implementation surface. Marta can teach the explicit-handle pattern instead: a tool such as `create_basket()` returns a `basket_id`, and later calls such as `add_item(basket_id, ...)` take it. Handles are a tool-design pattern with no schema or wire format.